A theme in theme-factory, a skill for Claude in Anthropic's anthropics/skills repository, has three parts: a cohesive color palette with hex codes, complementary font pairings for headers and body text, and a distinct visual identity suitable for different contexts and audiences. The purpose that the skill states for itself is to apply consistent, professional styling to presentation slide decks.